**Where can I see when my Claude usage credits expire? Will anyone warn me first?**

Open Settings in your Claude account and go to the Usage page, which lists the expiration dates for your usage credits. Those are the credits that Pro, Max, and Ultra subscribers buy to keep working past their plan's included limits. You'll also get a warning, because Anthropic emails you before purchased credits expire. As background, credits bought on or after December 7, 2026 generally expire 12 months after purchase, earlier purchases don't expire, and dates may vary in certain countries.